`completed` is the `status` of a Claude Managed Agents dream that finished successfully, and at that point `outputs` holds the new, fully populated memory store. Two other terminal values exist: `failed`, for a run that ended with an error, and `canceled`, for a run that was canceled. Both leave the output store as-is, with partial contents. That partial store can be inspected, or cleaned up through the Memory Stores API when it isn't needed. A dream is a research-preview job on the Claude API that reorganizes agent memory from an existing store and past sessions.